In a newsroom tool, an editor discusses a draft slowly with Claude Opus 5.5, then presses a button that fires rapid automated headline revisions in the same conversation. The developer fears that shortening the storage time at that point discards everything saved.

It does not. Prompt caching on the Claude API keeps a repeated prompt prefix for 1 hour or 5 minutes, and stepping down causes no rewrite. Anthropic measured this on October 21, 2026, on Claude Fable 5.1, Claude Opus 5.5, Claude Sonnet 5.5 and Claude Haiku 5.5 (Messages API, no tools, adaptive thinking, `high` effort). In a conversation cached at 1 hour, a 5-minute request read everything and wrote only its new turn, 12 of 12 times.

So use 1 hour for the slow phase and 5 minutes for the burst. The opposite move, 5 minutes to 1 hour, rewrote the whole prompt.